**Q: Is there something for Claude that pulls data off the web? I keep hearing the name Firecrawl.**

Yes. Firecrawl is a plugin listed in the Claude marketplace, and its listing sums up its purpose as "Search and extract web data." A plugin here is an add-on that gives Claude extra tools to call. The Firecrawl page in the marketplace has an "Add to Claude" button, which is how it gets added to Claude. Its tagline names the two halves of the job: finding things on the web through search, and extracting the data from what turns up.